**Q: Our self-hosted Claude Managed Agents deployments are split per tenant, but they use the same model gateway and secret manager. Anything extra to configure?**

Yes, keep the deployments apart in those services too.

For the model gateway, which sends the server's model calls on to a provider, give each deployment its own value for a header under `inference.headers`. A header such as `x-tenant-id` works: with a different value per deployment, you can tell the deployments apart at the gateway.

For the secret manager, where the server keeps the secret of each new vault credential once you configure one, keep the deployments' secrets apart from each other.